**Q: My plugin is already on the newest version, yet `claude plugin update` said it failed and exited 1. How can an update with nothing to update fail?**

The command may have more to do than check the version. When a Claude Code plugin is already at its latest version, `claude plugin update` can also retry a dependency install that never finished in the plugin's cached copy. The retry runs in some cases and is skipped in others. If it runs and fails, you get exit code `1` and this message, along with the reason:

```text
Failed to update plugin "formatter@my-marketplace"
```

Read that reason to see what went wrong. This behavior starts with Claude Code v2.1.287. Earlier versions reported the plugin as being at its latest version and did not retry the install.